Retained channel memory and session transcripts are incompatible with Zero Data Retention (ZDR), the arrangement on Claude for Enterprise under which Anthropic does not store Claude Code prompts and model responses after the response is returned, except where needed to comply with law or combat misuse. The feature that retains both is Claude Tag, so a Claude Code organization with ZDR enabled finds Claude Tag disabled in the backend.